**Release checklist: before Claude's text editor tool touches real files**

Use this list when an application that offers the text editor tool (`str_replace_based_edit_tool`) through the Claude Messages API is about to move from a scratch folder to files people care about. The tool lets Claude view, create and edit text files, and it reaches your local filesystem through code you write, so the safeguards must be in that code.

An implementation has four steps: initializing the editor, handling tool calls by command type, adding security measures, and processing Claude's responses to extract and run the calls. The checks below cover the first and third.

*Initialization*

- [ ] Helper functions exist for the file operations, such as reading, writing and modifying files.
- [ ] The team has considered building backup functionality at this stage, so that a mistaken edit can be recovered.

*Security measures*

- [ ] File paths are validated to prevent directory traversal, meaning a `path` value that climbs out of the folder the tool is supposed to work in.
- [ ] A backup is created before a change is made. For important files this is not optional: always back them up before allowing an edit.
- [ ] Permissions checks are implemented.
- [ ] All inputs are validated, not just `path`, so that values such as `old_str`, `file_text` or `insert_line` don't cause unintended changes.
- [ ] Errors are handled gracefully. A missing file, for instance, is reported to Claude in a `tool_result` block, the block that returns a tool's outcome:

```json
{
  "type": "tool_result",
  "tool_use_id": "toolu_01A09q90qw90lq917835lq9",
  "content": "Error: File not found",
  "is_error": true
}
```